A client that lists cloud-run sessions by project through the Claude Compliance API may get back the message `project_ids[] holds a value that is not a valid project id.` One of the supplied values is malformed. This is one of several 400 responses of type `invalid_request_error` that `GET /v1/compliance/apps/sessions/remote` returns when it cannot apply a project filter. The parameter to inspect is the array filter `project_ids[]`.